**Briefing for reviewing attorneys: reading output from brief-section-drafter**

**What arrives.** The brief-section-drafter skill, from the litigation-legal plugin in Anthropic's claude-for-legal repository, has Claude deliver a brief section in house style with verification markers inline. A preface titled "Drafting Notes" comes first. It is addressed to the reviewing attorney and is not part of the brief. Its work-product header differs by the user's role, and these fields follow:

```markdown
## Drafting Notes — [Section] — [date]

**Theory tie-in:** [How this section supports the case theory]
**Authorities relied on:** [list — all need Shepardizing]
**Record cites to verify:** [N] flagged inline
**Open questions for the partner:** [anything the draft assumes that should be confirmed]
**Length:** [words/pages vs. house norm]
```

**First warning: cite check before filing.** The notes state that an AI model generated the citations and that they have not been verified against a primary source. Each case, statute and regulation should go through Westlaw, CourtListener or the firm's research platform for accuracy, good-law status and subsequent history. The template adds that fabricated or misquoted citations in filed briefs have resulted in Rule 11 sanctions.

**Second warning: "Draft only — not a filing."** Filing carries Rule 11 / Rule 3.3 exposure. A licensed attorney reviews, edits and takes professional responsibility before the section goes on the docket.

**Where to start.** Each citation carries a tag showing its origin. The skill holds that those tagged `verify`, such as `[model knowledge — verify]`, are more likely to be fabricated than tool-retrieved ones and deserve the first look. Claude is instructed never to remove or merge the tags, because they are the attorney's quickest guide to which citations to Shepardize first before filing.